"Did we alter the prompt, or did the cache just not get used?" asks the owner of a ski-resort information bot after a costly weekend. The developer has been treating these as one question.

On the Messages API they are two questions with two signals. Cache diagnostics, which compares a request with the previous one, fills the response's `diagnostics` field and says whether the request changed. The counter `usage.cache_read_input_tokens` says whether the prompt cache hit. The comparison concerns request structure and is independent of whether a hit occurred, so reading both values shows where to look.

They should be combined only when the turn passed a real `previous_message_id` and the comparison finished. That excludes first turns sent with `previous_message_id: null`, turns where `cache_miss_reason` is `null` (still pending), and the types `previous_message_not_found` and `unavailable`, where no comparison was produced.